**Q: We offer zero data retention to the customers on our platform. Once their Claude API requests carry user profile IDs, we're finished, correct?**

Possibly not. User profile setup has an additional step if you offer your end customers (customers who use Claude through your product or platform) zero data retention, or ZDR, in promptable offerings on certain models. When those conditions hold, you need to:

1. Accept terms that cover your end customers' traffic.
2. Check which end customers are eligible.
3. Split your traffic into workspaces.

Accepting the terms comes first, followed by the eligibility check and workspace split. All of this is in addition to creating a profile per end customer, sending its ID on each request, and checking that requests carry an ID.